**Mid-conversation system messages: accepted positions**

A mid-conversation system message is an entry with `role: "system"` inside the Claude API `messages` array. What precedes it decides whether it is valid. It may follow a user message, such as a `tool_result` turn, or it may follow an assistant message that ends in a server-tool result. Every other position returns a 400. That error concerns placement alone and is separate from a thinking-binding failure, where preserved thinking finds that a replayed `thinking` block no longer matches its conversation.